**Commands that ask for a password or confirmation: use another terminal**

If a command is going to stop and ask you to enter a password or confirm an action, open a separate terminal for it instead of launching it from the Claude Code prompt. The risk is that it may not wait for you. It might go ahead with an empty password, or with its default answer, which can be yes. The cause is a limit of `!` shell mode: in the Claude Code CLI, you can't type into a shell mode command as it runs.